A platform engineer at a logistics firm is setting up a nightly job that copies the company's project label names from Claude into an internal wiki. He asks the organization's administrator for a credential, and she wants to know exactly what kind to hand over.

The job calls List Project Tag Keys (`GET /v1/organizations/apps/project_tag_keys`) in the Claude Admin API, which lists the tag keys, the names that appear in a project's `tags`. The credential that this endpoint accepts is an organization-level Admin API key with the `read:project_tags` scope. Both parts matter: the key belongs to the organization level, and it carries that scope. In curl he sends it as `Authorization: Bearer $ANTHROPIC_API_KEY`.

The Admin API for project tags is in beta for eligible Claude Enterprise organizations, so each request also includes `anthropic-beta: ce-project-tags-2026-10-09`.